**A developer can't see their cloud scheduled tasks**

Cleaning up unwanted cloud scheduled tasks under the unified HIPAA configuration on Claude Enterprise falls to individual developers, since nobody's list shows another developer's tasks. A developer who opens the list on the web needs **Cloud sessions** for Claude Code enabled as well. Pausing or deleting stale tasks should be requested immediately once the tasks are able to run. The setting that both runs the tasks and makes them visible to their owners is the **Scheduled tasks** toggle, and the list stays hidden while it is off.